# Tool Reference: The Craft.io MCP Server for Claude

The Craft.io MCP (Model Context Protocol) server exposes named tools to Claude for working with data held in Craft.io, a product management platform. The tools named on its Claude marketplace listing fall into groups by the kind of record that they address.

**Work items.** Tools in this group include `create_item`, `get_item`, `list_items`, `delete_item` and `add_item_comment`, along with two bulk tools, `bulk_create_items` and `bulk_update_items`.

**Customer feedback.** This group includes `create_feedback`, `get_feedback_item`, `list_feedback_items` and `add_feedback_comment`. Its bulk tools are `bulk_update_feedback_items` and `bulk_manage_feedback_connections`.

**Feedback portals.** One listing tool, `list_feedback_portals`, sits beside five tools that share the `get_portal_` prefix: `get_portal_categories`, `get_portal_companies`, `get_portal_custom_fields`, `get_portal_forms` and `get_portal_importances`.

**Portfolios.** The names here are `get_portfolio_fields`, `get_portfolio_item` and `get_portfolio_terminology`.

**Workspaces.** Two tools carry the workspace name, `get_workspace_custom_fields` and `get_workspace_terminology`.

Several naming patterns make the set easier to remember. The work item and feedback groups mirror each other in part: `create_item` pairs with `create_feedback`, `get_item` with `get_feedback_item`, `list_items` with `list_feedback_items`, `add_item_comment` with `add_feedback_comment`, and `bulk_update_items` with `bulk_update_feedback_items`. Four of these tools begin with `bulk_`, two for work items and two for feedback. The word "terminology" appears twice, once for portfolios and once for workspaces, while `custom_fields` appears in one portal tool and one workspace tool. Every portal, portfolio and workspace tool named above begins with either `get_` or `list_`.